**Q: What's waiting at the end of the Claude for Government organization setup wizard? I'd like one view of whether we're good to go.**

The last step, **Finish**, gives you that view. It shows the full readiness checklist for your Claude for Government organization, whereas the earlier **Seats & credits** step shows its own status lines drawn from the Readiness page checks. For what each check means, read the Readiness documentation. The setup banner in the organization admin portal is a second signal: it goes away once every required item is complete and returns if a required item later becomes incomplete.